Claude's monthly recap, the Reflect page that summarizes your use of Claude on Free, Pro, Max and Ultra plans with memory on, draws on Claude Code sessions and Cowork tasks in the cloud but is designed to skip some of them. Sessions and tasks that run only on your computer are left out. So are cloud sessions where Anthropic can tell that Claude used a tool on your computer, phone or browser, and sessions that use a health integration or your linked accounts in Personal Finance. The time you have Claude open during these sessions is still recorded.